# Design note: a live view of a Claude Managed Agents team

**Context.** A coordinator agent delegates to subagents, each running in its own session thread. The goal is to display everyone's text while it is generated, using the Managed Agents beta (`managed-agents-2026-04-01`) and the Anthropic Python SDK (`anthropic>=0.118.0` for `event_deltas` on thread streams).

**Constraint 1: a connection previews only the thread it reads.** The session-level stream carries previews for the primary thread, where the coordinator runs. Each child has a separate endpoint, `GET /v1/sessions/{session_id}/threads/{thread_id}/stream`, and its previews appear nowhere else.

*Decision:* one stream per thread. The main loop reads the session-level stream. Whenever a `session.thread_created` event arrives, the loop takes `session_thread_id` and `agent_name` from it and starts a watcher for that child in a background thread.

**Constraint 2: deltas are never replayed.** Connecting while a model request is already in flight yields no deltas for that request, and a reconnect doesn't recover missed ones.

*Decision:* attach immediately on `session.thread_created`, with no waiting, so the child is visible from its first response onward.

**Constraint 3: deltas are best-effort.** They may stop under load, and all of the deltas for a given message can be shed. The complete content comes in the buffered `agent.message` event that follows.

*Decision:* treat preview text as a scratch buffer for display and the buffered event as the record. Any comparison of preview and final text first confirms that the two ids are equal, since the held snapshot could belong to the previous message.

**State handling.** The SDK function `accumulate_managed_agents_event`, from `anthropic.lib.sessions`, merges `event_start`, `event_delta` and the buffered event into a single snapshot and swaps out the preview once the record lands. Every stream connection gets its own accumulator.